**Is Claude's Microsoft 365 connector all or nothing, or can we switch off just parts of it?**

You can do either. For work or school accounts, disabling the Microsoft 365 connector in Claude organization settings is a complete shutdown of all its access. To disable only specific capabilities, revoke the matching permissions in the Microsoft Entra Admin Center. For example, revoking `ChatMessage.Send`, `ChannelMessage.Send` and `Chat.Create` blocks Claude from sending Teams messages.

Individual people have a control of their own as well. During a chat, they can disable capabilities by selectively toggling off the connector's tools.